**Questions and answers before starting the Claude Academy course on building an MCP server**

**What do the letters MCP mean?**
They stand for Model Context Protocol. The protocol is an open-source standard, and an MCP server is what a developer builds to connect Claude to an API.

**Who is the course meant for?**
The course at academy.claude.com/courses/build-an-mcp-server is aimed at developers who want Claude connected to an API.

**Which programming language should I know?**
Python. The prerequisite is being able to read it.

**Do I need experience with APIs?**
Yes. You should already have called an HTTP API before you begin.

**I read Python comfortably but have never called an HTTP API. Am I ready?**
You meet one of the two prerequisites. The course expects both the ability to read Python and prior experience calling an HTTP API, so the second one is still open for you.

**I have called HTTP APIs from another language and can follow Python code when I see it. Do I qualify?**
Both prerequisites are met. One is about reading Python and the other is about having called an HTTP API, and your background covers each of them.

**What will I be able to do at the end?**
You'll know how to write MCP tools, how to test them, and how to host an MCP server so that others can use it.